**Planning a small team demo on the self-hosted Claude Managed Agents Compose stack. If I pre-create a dozen sessions, will they all be ready to use tools?**

No. The stack starts 10 workers, and each worker runs one session's sandbox container at a time, so at most 10 session containers run at once.

Pre-creating also uses up workers. A session takes a free worker at the moment you create it, not when its first message arrives, and a session that never gets a message keeps that worker for up to an hour. Once all 10 workers are taken, tool calls from any other session wait until one is available. To see how many are in use, run:

```bash
docker ps --filter label=cma-server.sandbox
```

If it lists 10 containers, archive the sessions you don't use with `ant beta:sessions archive --session-id <session-id>`.